`marketplace:write:app` is a granular OAuth scope of the Zoom Marketplace App API. In the Zoom plugin's `granular-scopes.md`, part of Anthropic's knowledge-work-plugins repository, Create apps is listed with `marketplace:write:app`, `marketplace:write:app:admin` and `marketplace:write:app:master`. The endpoint Deletes an app uses `marketplace:write:app` or `marketplace:write:app:admin`, write scopes rather than a delete scope. Enable or disable user app subscription is listed only with `marketplace:write:app:admin`.